After a junior administrator edited the managed configuration, employees reported that their chats and tasks view had vanished and only the coding side remained. His change looked harmless: he had typed `Standard` with a capital letter.

The cause is how Claude Desktop on 3P (third-party deployments) parses `desktopHome`, the key that controls Unified Claude, the combined view of chats and tasks. Its accepted values are `standard` and `off`. Any non-empty value that the app does not recognize, `Standard` included, is treated as `off`, which leaves only Code, or nothing where Code is off.

Leaving the key out would have worked, since an unset `desktopHome` is read as `standard`. He can either remove the key or correct it to lowercase:

```json
{"desktopHome": "standard"}
```